`typ` and `token_use` are two of the values that a receiver (an MCP server or gateway) checks on an agent identity token from self-hosted Claude Managed Agents. The token header's `typ` must be `agent+jwt`, and `token_use` must be `agent`. Along with these and the signature, the receiver confirms four claims: `iss` equals the issuer URL, `aud` equals the receiver's own audience, `exp` lies in the future, and `iat` does not lie in the future. Accepting a request requires all of them to hold.